**Can someone show a curl command that fetches one hour of events from Anthropic's compliance Activity Feed?**

Send a GET to `/v1/compliance/activities` on the Compliance API, with the hour given as a time window:

```bash
curl --fail-with-body -sS -G \
  "https://api.anthropic.com/v1/compliance/activities" \
  -H "x-api-key: $ANTHROPIC_COMPLIANCE_ACCESS_KEY" \
  -H "anthropic-version: 2026-10-21" \
  --data-urlencode "created_at.gte=2026-04-20T07:00:00Z" \
  --data-urlencode "created_at.lt=2026-04-20T08:00:00Z" \
  --data-urlencode "limit=5000"
```

Here `created_at.gte` is the lower bound and `created_at.lt` the upper bound, covering 07:00 up to 08:00 UTC on 2026-04-20. `limit=5000` asks for the largest page allowed. The key goes in `x-api-key` and must hold the `read:compliance_activities` scope, and the `anthropic-version` header is `2026-10-21`. This style of request is called window polling.